**To stay future-proof, I plan to have my Inference hooks parser skip every key it doesn't recognize. Any catch?**

The approach is right, with one exception. In Inference hooks (Claude Enterprise only), your AI security server must never reject a request over an unrecognized block type or field. It should ignore unknown fields anywhere in a frame (the request body Anthropic sends), unknown keys in `metadata`, new `source.application` values, content blocks with an unrecognized `type`, and messages whose `role` is neither `user` nor `assistant`, which a later revision may add.

The exception is a tool's arguments in `input`. Those keys aren't protocol fields, so your skip logic must not apply to them. Scan them even when the names are new to you.